The built-in `/diff` feature of Claude Code ships as a mod, one of the small TypeScript functions that change how Claude Code works. Users can turn it off in `/plugin` or replace it with their own version. It is one example of the built-in features delivered this way. On October 1, 2026, Anthropic said it plans to move more built-in features to mods over time, so that users can pare Claude Code down to a small core and add back only what they want.